**How much does memoryStores.update really allow?**

*Reviewing IAM for Claude Models on Google Cloud (Anthropic managed). My reading is that `memoryStores.update` only edits the store itself and can't remove anything. Right?*

That reading is too narrow. Beyond updating the store, `memoryStores.update` authorizes creating, changing and deleting individual memories, and redacting a memory version. Both of these routes are checked against it:

```
DELETE /v1/memory_stores/{memory_store_id}/memories/{memory_id}
POST /v1/memory_stores/{memory_store_id}/memory_versions/{memory_version_id}/redact
```

So a caller holding the update permission can delete a single memory without `memoryStores.delete`. The delete permission applies to the whole store, through `DELETE /v1/memory_stores/{memory_store_id}`. Among the predefined roles, `roles/claude.user` and `roles/claude.admin` include both permissions, and `roles/claude.viewer` includes neither.